Docker Compose installs of the Claude Enterprise MCP tunnel stack renew the server certificate on the first host only, through the daily schedule from setup. This holds for the setup token and your own CA options. Copy each new certificate to any added hosts. To read the expiry date, run this on every host from the install's deployment directory:

```bash
sudo openssl x509 -in data/tls.crt -noout -enddate
```